When a founder asks "is anyone actually doing this?" about Claude Managed Agents, the launch-your-agent skill answers with production customer stories. Its example bank claims that these deployments have two things in common: no infrastructure has to be built because the harness is managed, and the agent works within existing systems such as the codebase, wiki, ticketing and chat. The stories are in two posts on the Claude blog, "Claude Managed Agents: get to production 10x faster" and "the evolution of agentic surfaces".